# Actors: how cost is attributed to an identity

An *actor* is the identity to which the Claude API's analytics attribute a piece of usage. The Get Cost By Dimension endpoint (`GET /v1/organizations/analytics/cost`, in beta behind the `anthropic-beta` value `analytics-usage-cost-2026-08-24`) reports it in `group.actor` when `actor` is in `group_by[]`.

A request can involve several identities, so the endpoint applies an order of precedence. The user comes first, if one is attributed. Failing that, the usage goes to the service account, then to the federated (cloud-platform) identity, and last to the API key.

The actor's `type` tells you which kind was chosen and which fields accompany it:

| `type` | Identifying fields |
|---|---|
| `user_actor` | tagged `user_id` |
| `service_account_actor` | `service_account_id` |
| `federated_actor` | `provider` and `subject` |
| `api_actor` | `api_key_id` |

A separate dimension, `group.actor_type`, takes the same four values and matches `actor.type` when `actor` is set. It is populated only when `actor_type` is in `group_by[]`.

Federated actors need two fields. The `provider` is the trusted provider that asserted the caller's identity. An `aws` provider carries `account_id` and `signed_principal`, the AWS-signed ARN of the IAM principal that made the requests. An `azure` provider carries `subscription_id`, a `gcp` provider carries `project_number`, and an `oidc` provider carries `issuer`, the federation issuer's URL.

The `subject` is that provider's identifier for the caller. On `aws` it is the IAM principal ARN, which makes one role a single actor across all its sessions. On `gcp` it is the IAM principal identifier as Google Cloud reports it, such as `serviceAccount:<email>`, `user:<email>` or a `principal://...` URI.